**In Claude's chat interface I click "Add from Google Drive" myself. Since MCP prompts are the user-triggered primitive, doesn't that make it a prompt?**

It's an understandable guess, but "Add from Google Drive" in Claude's official interface demonstrates resources, the app-controlled primitive of the Model Context Protocol (MCP). Look at what happens after the click: the application fetches a list of your documents and displays them in the UI. That is the app obtaining data to serve its interface, which is what resources are for. A prompt is a predefined workflow that the user runs, and the interface's example of that is the set of conversation starter buttons below the chat input.